A retail group runs two Claude Enterprise organizations, one for its stores and one for its design studio. Kenji, an Owner in both, stopped Anthropic's tips and offers while working in the stores organization. A month later the designers, who belong only to the studio organization, still receive them, and nobody in the stores heard that anything had changed.

The switch Kenji used, **Email updates from Anthropic**, applies to email only and to one organization. A company with more than one organization has to change it in each one. In the studio organization, Kenji goes to **Anthropic support and updates** (called **Anthropic updates** in some organizations), turns the switch off, and selects "Turn off."

The silence in the stores is also normal, because members are not notified when the setting changes. If Kenji wants staff to know, he has to tell them himself.